**Is the Claude Tunnels API stable enough to build on?**

*We've shipped against plenty of versioned APIs, so I'm assuming Anthropic will give us a deprecation window before changing anything in the Tunnels API. Correct?*

That assumption doesn't hold here. The Tunnels API in the Claude API is in research preview, and it may change without a deprecation period, so you can't count on a transition window before its behavior shifts.

Calls to it also require a beta header. An endpoint such as `GET /v1/tunnels/{tunnel_id}/certificates`, which lists the certificates registered on a tunnel, must be sent with:

```
anthropic-beta: mcp-tunnels-2026-06-22
```

Plan your integration around the preview status: the header is required, and changes can arrive with no deprecation period.